A remote MCP server may offer many tools when an application wants Claude to use only a few. With the MCP connector (beta) in the Claude API, the approach is an allowlist: turn every tool off by default, then override that default for chosen tools by name. Both steps happen on the `mcp_toolset` entry in `tools`, through optional fields. Per-tool overrides go in `configs`, keyed by tool name, and the server-wide default goes in `default_config`, written as `"default_config": {"enabled": false}`.